`BetaToolRunner`, the Anthropic Go SDK type that runs the loop between Claude and your tools, decides what to do next from each message's `StopReason`. A value of `tool_use` makes it run the requested tools. With `pause_turn` or `compaction`, it sends the turn back unchanged so the server can resume it. Any other reason, such as `end_turn` or `max_tokens`, ends the loop, and the runner returns that final message without running tools.